chart_01 Stock Price Performance and chart_34 Historical Valuation Multiples are the two required charts in Task 4 (Chart Generation) of the initiating-coverage skill, in `anthropics/financial-services`, whose data comes from outside the skill's earlier tasks. For chart_01 the workflow names Yahoo Finance, Bloomberg and Alpha Vantage as providers. For chart_34 it names Yahoo Finance and Bloomberg, and the figures needed are historical P/E (price-to-earnings) and EV/EBITDA (enterprise value to earnings before interest, taxes, depreciation and amortization).